Logging which URL Claude requested, what came back and when requires pairing two blocks in the Messages API response. The request looks like this:

```json
{
  "type": "server_tool_use",
  "id": "srvtoolu_01234567890abcdef",
  "name": "web_fetch",
  "input": { "url": "https://example.com/article" }
}
```

The outcome is the next block, which repeats that `id` as its `tool_use_id`. Inside it are the fetched `url`, the `retrieved_at` timestamp and a `document` whose `source`, for text pages, has type `text` and `media_type` `text/plain`, alongside a `title`. That block is a `web_fetch_tool_result`, and its `content` type is `web_fetch_result`.